**Q: Am I right that usage examples can live inside the slash command file itself, above the part that does the work?**

They can, and the "embedded examples" pattern does exactly that. It appears in `documentation-patterns.md`, a reference of the command-development skill in the plugin-dev plugin, in Anthropic's claude-plugins-official repository. The Claude Code command file opens with a Basic Usage section, such as `/feature analyze src/`. An Advanced Usage section then shows an option and what it adds: `/feature analyze src/ --detailed` provides a feature breakdown by file, usage patterns and optimization suggestions. Numbered Use Cases follow, each pairing an invocation with a one-line explanation, for example `/feature analyze src/components` with "Focus analysis on components directory only." The command implementation comes after all of this documentation.